**`Resources` in C# and Go, `resources` elsewhere**

`Resources` is the C# and Go spelling of `resources`, the session creation field in Claude Managed Agents (beta, Claude API) where you list the memory stores that a session should have. It can name up to 8 memory stores for one session. The field works the same whichever environment type the session runs on: a session on a self-hosted environment, where your own worker mounts the stores, lists them exactly as a session on a cloud environment does.